**The `once` field on Claude Code hook handlers**

`once` is an optional hook handler field that Claude Code honors only in skill frontmatter. Setting it to `true` lets Claude Code remove the hook after a successful run. On a tool event, match one tool's name, such as `Bash`.

Unsuccessful runs leave the hook in place. After a synchronous run fails, times out, or exits with code 2, the hook runs again on the next matching event. On v2.1.359 or later, a `command` hook that returns a JSON block or deny decision also runs again.